What does a family historian see if a web lookup drops halfway through a question about an ancestor's village? The developer of a genealogy helper, built with `claude-opus-5-6` and web search on the Claude API, is unsure whether the app has to step in and notify Claude.

Web search is a server tool, meaning Claude runs it internally and the app's code does not execute it. When a server tool runs into an error, such as a network issue during a search, the API returns that error inside the tool's result block. The app sends no `is_error` result, because that flag is for client tools, the ones the app runs.

In most cases, Claude then moves on with another approach or gives the user an explanation. That is the usual outcome and not a guarantee. The developer can read the error from the result block, and web search has its own error codes.